**Working out the tool version from saved responses**

*Our logs kept Claude API responses but not the requests. Can I tell which services were still on the old code execution tool?*

Yes, the result type gives away the generation. A response containing `code_execution_result` came from the legacy Python-only tool, `code_execution_20250522`. One containing `bash_code_execution_result` (Bash commands) or a type that matches `text_editor_code_execution_*_result` (file operations) came from `code_execution_20250825` or later.

Match the full type string, because `bash_code_execution_result` ends with the legacy name and a substring search would flag it wrongly. The block type also can't narrow things down among the current versions: `code_execution_20250825`, `code_execution_20260120` and `code_execution_20260521` all return the same response blocks.